The scvi-tools skill in Anthropic's bio-research plugin lists four key resources. Two are at docs.scvi-tools.org: the scvi-tools documentation and the scvi-tools tutorials. The third is the Model Hub on Hugging Face at huggingface.co/scvi-tools. The fourth is the GitHub issues page of the scverse/scvi-tools repository, at https://github.com/scverse/scvi-tools/issues.